**`browser_toolset_20260801`: `type` plus three fields**

`browser_toolset_20260801` is the `type` value that adds the browser use tool to the `tools` array of a Claude Messages API request. The entry has no `name`. Beyond `type`, it accepts three fields: `configs`, `cache_control` and `allowed_callers`. Of these, `configs` carries settings for individual member tools, keyed by member name. The rules that the three fields have in common with the computer use toolset are the general rules for client toolsets, the Anthropic-defined toolsets whose calls your own application runs.